**Rejected or refused? Two ways a Claude call from C# ends without an answer**

Logs that say only "no answer" hide two different events. With the Anthropic C# SDK, it helps to sort them before choosing a remedy.

**A rejected request** returns a 400 error because of how it was built. Prefill is one cause: the input ends with an `AssistantMessageParam` meant to start the model's reply. Claude Haiku 5.5, Sonnet 4.6+, Opus 4.6+, Fable 5/5.1/5.2 and Mythos 5/5.1/5.2 don't support prefill. The remedy is to change the request by removing the trailing assistant message and using structured outputs through `OutputConfig.Format`.

**A refused request** returns a response whose `StopReason` is `"refusal"`. Its `StopDetails` holds a category and an explanation, which make a far better log line:

```csharp
if (response.StopReason == "refusal" && response.StopDetails is { } details)
{
    Console.WriteLine($"Refused [{details.Category?.Raw()}]: {details.Explanation}");
}
```

Here the remedy is a refusal fallback, a second model that serves the declined request. You have to ask for it; otherwise the refused request stops there. The Claude API and Claude Models on Google Cloud (Anthropic managed) have server-side fallbacks under the beta `server-side-fallback-2026-07-01`. Anywhere else, attach a handler through `Handlers` on the platform's client, illustrated with `AnthropicClient`:

```csharp
using Anthropic.Helpers;

var client = new AnthropicClient {
    Handlers = [new BetaRefusalFallbackHandler { Fallbacks = [new("claude-opus-4-8")] }]
};
```

One combination is excluded: the handler isn't available to a `claude-sonnet-5-5` request that sends `between_tools`.